# Troubleshooting: Claude Code stays silent after you step away

Two separate Claude Code features tell you what happened while you were gone: phone push notifications and the session recap in the terminal. Each has its own reasons for not appearing.

## No push notification arrives

`agentPushNotifEnabled` permits Claude to notify your phone when it judges a message worthwhile, for instance after a long task completes. Check these causes:

- **Setup is incomplete.** Setting the key to `true` delivers nothing until you finish the mobile push notification setup steps.
- **Remote Control is not connected.** A local session can send a push while Remote Control is connected, so confirm the connection.
- **The session runs under `claude remote-control`.** Sessions under that server take the value stored with your account instead of the key. Start a terminal session, run `/config`, and set **Push when Claude decides**. If it already looks right, change it and then change it back so that the value gets saved to the account. The row is listed only with feature-flag fetching on.

## No recap appears on return

The recap is a single line that Claude Code shows when you come back to the terminal after a few minutes. It is on unless something turns it off, because `awaySummaryEnabled` is unset by default. Look for the following:

- **Non-interactive mode.** Claude Code never shows the recap there.
- **A settings file disables it.** The Boolean can be in any settings file, so search them all for this entry:

```json
{
  "awaySummaryEnabled": false
}
```

- **Session recap is off in `/config`.** Turning off that row also stops the recap.
- **An environment variable overrides the key.** `CLAUDE_CODE_ENABLE_AWAY_SUMMARY` wins over `awaySummaryEnabled` for one session, and it can force the recap either on or off.